Header or body? For the project ID on an Enterprise Frontier Safeguards (EFS) call to Claude through Amazon Bedrock, the answer depends on the API, and streaming doesn't change it. The profile ID that identifies the end customer moves as well.

| Project ID goes in | `user_profile_id` goes in | API |
| --- | --- | --- |
| `anthropic-workspace-id` header | Body | Messages |
| `projectIdentifier` in the body | `additionalModelRequestFields` | `Converse` |

A header for the project therefore points to Messages in this comparison, while a body field for it points to `Converse`.